**Code review: a summary script for Managed Agents deployments**

The script under review reads `deployment.json`, a saved response from the Claude API's Get Deployment endpoint in the Managed Agents beta. That endpoint returns a `BetaManagedAgentsDeployment` object, which describes a configured instance of an agent.

```bash
jq -r '"agent: \(.agent)",
       "budget USD: \(.budget.max_list_cost.amount)"' deployment.json
```

**Comment 1: the budget prints a hundred times too high.** In the sample response, the budget is `{"type": "limit", "max_list_cost": {"amount": "2500", "currency": "USD"}}`. The amount is in cents, which makes this limit $25. It is also a string, so convert it to a number before dividing by 100.

**Comment 2: `agent` is an object, not an ID.** It holds `id` (starting `agent_`), `"type": "agent"` and a `version` number such as 1. Print the ID and version separately. The environment is referenced differently, by a plain `environment_id` starting `env_`, and `vault_ids` is an array of IDs starting `vlt_`.

**Comment 3: the summary omits the deployment's own details.** Besides `agent` and `budget`, the sample contains `id`, `type`, `name`, `description`, `status`, `environment_id`, `vault_ids`, `initial_events`, `resources`, `metadata`, `schedule`, `async_tools`, `paused_reason`, `archived_at`, `created_at` and `updated_at`. Adding `id`, `name` and `status` tells the reader which deployment the numbers belong to.

Revised version:

```bash
jq -r '"\(.id) \(.name) [\(.status)]",
       "agent: \(.agent.id) v\(.agent.version)",
       "environment: \(.environment_id)",
       "vaults: \(.vault_ids | join(", "))",
       "budget USD: \(.budget.max_list_cost.amount | tonumber / 100)"' deployment.json
```

Run against the sample, the first line reads `depl_011CZkZcDH3vPqd7xnEfwTai Daily order report [active]` and the last reads `budget USD: 25`.